**Where do I find the JSON schema for Claude's bash and text editor tools?**

*I'm new to the Claude API. My own tools all have an `input_schema`, so I assume I need to paste one in for bash and the text editor too. Which one?*

You don't supply one. Anthropic defines both tools, and they are schema-less: the shape of their input is built into the model, and you cannot modify it. A declaration consists of a `type` and a `name`, and you must not pass an `input_schema` with it:

```json
[
  {"type": "bash_20250124", "name": "bash"},
  {"type": "text_editor_20250728", "name": "str_replace_based_edit_tool"}
]
```

Your user-defined tools work differently. Each of those still needs a name, a description and a JSON Schema for its inputs.